Quarterly variance reviews at a solar installer need two abilities at once: general spreadsheet handling and the company's own margin-analysis method, which has already been uploaded. The developer had sketched two separate agents passing work between them.

One agent is enough. Claude Managed Agents (beta, header `managed-agents-2026-04-01`) lets pre-built and custom skills, both reusable packages of expertise, share one `skills` array at agent creation. In Python:

```python
agent = client.beta.agents.create(
    name="Financial Analyst",
    model="claude-opus-5-6",
    system="You are a financial analysis agent.",
    skills=[
        {"type": "anthropic", "skill_id": "xlsx"},
        {
            "type": "custom",
            "skill_id": "skill_01AbCdEfGhIjKlMnOpQrStUv",
            "version": "latest",
        },
    ],
)
```

The first entry attaches Anthropic's Excel skill by its short name, and its omitted `version` defaults to `latest`. The second attaches the margin method by the `skill_*` ID returned when it was created. The agent uses either skill automatically when it is relevant.